The maintainer of a community garden's newsletter drafter noticed that the folder holding its Idira token sits on ordinary disk storage, and would rather it lived only in memory.

With Workload Identity Federation for the Claude API, spiffe-helper writes the Idira Secure Workload Access (SWA) token, a JWT-SVID, into `/run/swa-agent/anthropic`. Backing that directory with memory keeps the token off disk.

On Kubernetes, use an `emptyDir` volume with `medium: Memory`, mounted at `/run/swa-agent/anthropic` in both the spiffe-helper sidecar and the application container.

On VMs and bare metal, point `cert_dir` in spiffe-helper's `helper.conf` at a tmpfs directory. A reboot clears tmpfs, so the system service that runs spiffe-helper has to create the directory each time it starts. In systemd, the settings are:

```text
RuntimeDirectory=swa-agent/anthropic
RuntimeDirectoryMode=0700
```

In either case the file should be readable only by the workload, because any process that reads it can call the Claude API as that workload.